A logistics company runs a self-service portal where team leads adjust their staff's access to internal tools. The developer adding the company's Claude Enterprise organization to it plans a dropdown of every role, plus a remove button beside every name.

The Admin API supports a narrower design. It can assign only two roles, `user` and `managed`, whether on creating an invite or on updating an existing member's role. The dropdown should therefore offer just those two.

The three administrative roles are `owner`, `membership_admin` and `primary_owner`. They are assigned in claude.ai organization settings, and people who hold them can be neither modified nor removed through this API. A role update at `POST /v1/organizations/users/{user_id}` returns 400 if it targets such a member or tries to assign such a role. The developer disables both controls for those rows and points team leads to claude.ai organization settings.